Marguerite keeps a text file on her desktop with her team's NDA positions. Each time a draft arrives, she opens a new chat with Claude, pastes in the positions, uploads the form agreement, uploads the fallback wording, and only then asks her question.

A Claude project replaces that routine. A project stores the files and instructions she reuses in one place, and every chat started inside it draws on them. She can add the playbook, the form NDA, and the fallback clauses once, write her standing instructions once, and begin future NDA reviews as new chats in that project with nothing to paste.

NDAs are only one way to scope it. Marguerite could also create a project for a different agreement type, for a single matter, or for a policy area such as privacy.